**Q: How much control do I really have over a Managed Agents workflow run? Both shaping it and halting it.**

You have both kinds of control, and they go through the agent. In Claude Managed Agents dynamic workflows (beta), the session's agent writes the workflow, a program that runs many agents, but you can guide how a run goes about the work. Two examples of what you can steer are how it splits the work and what it does when one of its agents fails. You might tell the agent, "Give each agent one contract, and keep going if a reader fails, but list the failures."

To halt a run, ask the agent to stop it.